**We clone over SSH, use LFS, and keep projects in GitLab subgroups. Will that setup carry over to self-hosted Claude Managed Agents?**

None of those three will. The server supports neither SSH nor Git LFS. A repository URL must consist of one owner and one repository name, which rules out repositories in a GitLab subgroup.

Two further limits are worth checking before you migrate. The server refuses redirects, so a renamed repository needs its current URL, because the old URL's redirect won't be followed. Your Git host must also accept the token through HTTP Basic authentication, with the token as the password and `x-access-token` as the username.